Conversation-outcome grading is the default when a Claude app eval uses multi-turn conversations as inputs. What gets graded needs to be pinned down early, and three options exist: the final response only, each assistant turn independently, or the trajectory as a whole. Per-turn grading is chosen only when the person who owns the eval explicitly wants it.